**Q: I assumed Claude's plugin auto-connect would still enforce our SSO and MFA before letting someone into the connected app. Is that how it works?**

No. In the plugin auto-connect beta, which Anthropic announced on November 3, 2026, Claude connects members to an admin-configured plugin automatically at login. What it verifies at that point is that the person belongs to your organization, and it matches the member by email address. It does not check single sign-on (SSO), multi-factor authentication (MFA), or the sign-in rules that the connected app applies itself. Membership in the organization and a matching email are what Claude goes by.